**Twenty-four tools for Sanity content**

Twenty-four tools, spanning documents, schemas, projects, datasets, rules and documentation, appear on one Claude marketplace page for structured content management. Document handling takes up many of them, with names like `query_documents`, `discard_drafts` and `patch_document_from_markdown`, while others such as `list_workspace_schemas` and `migration_guide` address schemas and guidance. This set belongs to the Sanity connector, which lets users create, query and manage Sanity content directly from Claude.